Credentials for a wrapped Model Context Protocol (MCP) server are set on the MCP transport, the layer your code uses to connect to that server when serving its tools as Claude Managed Agents (beta) custom tools. The option to configure depends on the language. After `npm install @modelcontextprotocol/sdk`, a TypeScript project uses `requestInit`. After `go get github.com/modelcontextprotocol/go-sdk`, a Go project uses `HTTPClient`. In Python, the object handed to the transport is `http_client`.